Suppose an admin rewrites a Slack channel's Claude Tag instructions by hand while Terraform manages that channel. Most edits made outside Terraform survive only until the next `terraform apply`, which undoes them. A team that would rather prevent such edits than have them rolled back later can use Claude Tag read-only mode, which blocks most manual edits up front. This concerns Claude Enterprise organizations using Anthropic's Terraform provider, since the beta Claude Tag API isn't offered to others.